`mongodb-natural-language-querying` is a skill in the MongoDB Atlas (Managed MCP) plugin for Claude. It takes a request phrased in natural language and generates either a MongoDB query (`find`) or an aggregation pipeline, and its description specifies read-only generation. To do this, the skill works with the schema context of the collection and with sample documents.